Imagine a recipe assistant on the Claude API that has fixed cooking rules, a pantry list loaded once per session, and an oven status that updates every turn. For prompt caching, the rules go early, ahead of any `cache_control` breakpoint. The pantry list comes after that global prefix, where it is cached for the session. The oven status sits at the end, past the final breakpoint. The principle behind this arrangement is ordering by stability: never-changing, then per-session, then per-turn.